**Q: New to this. I set a Claude Code cloud task for 9:00 each morning and it began a few minutes after nine. Did I get the time zone wrong?**

A delay of minutes matches a known behavior: a run scheduled exactly on the hour, such as 9:00, can start several minutes late. Pick a few minutes past the hour, for example 9:07, to start close to the time you set.

As for time zones, the schedule trigger for Claude Code cloud scheduled tasks (research preview) runs a task on a recurring cadence or once at a specific future time. On the web you pick a preset frequency such as hourly, daily or weekly, and with a preset you enter the time in your local time zone.